`--fork-session` and `/branch` are two ways to fork a Claude Code session. On a fork, Claude Code copies the original session's file backups, which `/rewind` needs for code restores, into the new session. The copy can fail for a given backup, for example when the disk is full, and that backup is then missing in the fork. Rewinding the fork to a checkpoint that depends on it can fail with `No files were restored`.